**Counting round trips in a tool-using Claude question**

When Claude needs tools to answer, one question can turn into several Messages API requests with tool executions in between. An OpenTelemetry trace from the Claude Python SDK separates these steps: one span for the overall loop, one per request, and one per tool run, each with its own duration. Counting the request spans gives the number of round trips, and comparing durations shows the slow step. The helper that drives the loop, continuing until Claude no longer asks for a tool, is `client.beta.messages.tool_runner()`. Its spans appear when tracing is on, and their names are in beta.